A customer-support platform reads its model settings from a live admin panel on every request. When an admin adjusts the second-opinion settings at noon, chats that began in the morning pick up the change and some start failing.

For the Claude API advisor tool (beta `advisor-tool-2026-03-01`), the settings should be fixed per conversation. Set `caching` once, and change or remove the advisor only in new conversations. Removing the tool or changing its `model` or `caching` edits `tools`, which invalidates the thinking blocks already in the history. Where the history-editing check is enforced (every account on Claude Opus 5.6, Claude Sonnet 5.6, Claude Fable 5.2 and Claude Mythos 5.2), the request returns a 400 unless `thinking.block_binding.prefix_mismatch_behavior` is `"drop_block"` (beta `thinking-binding-controls-2026-08-01`) on it and all later requests.

The platform can save the advisor definition when a chat opens and reuse that copy until the chat ends.